Output that violates a schema can pass as a finished answer if a Python handler for Claude Messages API responses lists only some stop reasons. Consider a dispatcher with cases for `tool_use`, `max_tokens`, `model_context_window_exceeded`, `pause_turn` and `refusal`, whose `case _:` branch returns the text. That branch is meant for `end_turn`, yet any other unlisted value lands there too. An application with structured outputs or strict tools closes the gap by adding a case for `schema_enforcement_failed`, the stop reason that models later than Claude 5.5 can return for a schema mismatch; such a response gets discarded and its tool calls are not run.